The `fallbacks` field requests server-side fallbacks, and on Claude Models on Google Cloud (Anthropic managed) it is a beta feature. The beta includes the `"default"` form on Claude Sonnet 5.5:

```json
{ "fallbacks": "default" }
```

The API may reject the field. In that case the request should be sent without `fallbacks`, and the SDK's `BetaRefusalFallbackMiddleware` should be used in its place.